**Having Claude for Desktop launch a Ruby MCP server**

For Claude for Desktop to start a Ruby Model Context Protocol (MCP) server with `bundle exec ruby weather.rb`, the command line is split up in JSON: `bundle` becomes `command`, the remaining words become the `args` list, and the project directory to run in becomes `cwd`. These fields sit in an object keyed by the server's name, "weather", under `mcpServers` in `claude_desktop_config.json`. The Windows form is:

```json
{
  "mcpServers": {
    "weather": {
      "command": "bundle",
      "args": ["exec", "ruby", "weather.rb"],
      "cwd": "C:\\ABSOLUTE\\PATH\\TO\\PARENT\\FOLDER\\weather"
    }
  }
}
```